Tired of seeing his plugin overruled, a mobile developer copies the option name from a Claude Code notice, `allowModsToOverrideDenyRules`, and adds it to his project's settings file. Nothing changes. He tries his personal settings and then `--settings`, with the same result.

The option belongs to `sec-default`, the built-in mod that keeps a person's installed plugins from overriding deny rules, and the mod reads it only from the managed source:

```
$.settings.read({ source: "policy" })
```

The same key in a person's, a project's or a local settings file, or in `--settings`, is never consulted. To get the behaviour he wants, he needs his organization to set the option to the literal `true` in managed settings.

Breaking the read would not help him either. A policy that cannot be read leaves all the rules holding.